A news story gives one revenue figure for a logistics company, a broker's note gives another, and the annual filing gives a third. A research associate building a peer deck has to know which number wins.

For conflicts like this, the competitive-analysis skill in Anthropic's anthropics/financial-services repository gives Claude a ranked order:

1. 10-Ks and annual reports, which are audited.
2. Earnings calls and investor presentations, which carry management commentary.
3. Sell-side research, meaning analyst estimates, useful for private company sizing.
4. Industry reports such as McKinsey or Gartner, for market sizing and trends.
5. News, for recent developments only, verified against primary sources.

Under this order the audited filing outranks both the broker's note and the news story, so its figure is the one that belongs in the associate's deck.